An IT administrator at a logistics company looks after two hundred developer laptops. The security lead has handed her a short list of coding rules, such as how tokens must be compared, and wants them considered whenever Claude Code writes code. Opening a pull request against every repository would take weeks.

If the developers use Claude Code's security-guidance plugin, which reviews Claude's changes for vulnerabilities in the session, she can distribute the rules through device management. She pushes the user-scope file, `claude-security-guidance.md`, to `~/.claude/` on each laptop, where it applies to every project on that machine:

```markdown
- Use `crypto.timingSafeEqual` for token comparison instead of `===`.
```

String-match rules in `security-patterns.yaml` can be pushed to the same directory, though YAML needs PyYAML to be importable. Guidance informs the reviewer without blocking writes, and it shares an 8 KB cap with project and project-local guidance.